**Session title in Claude Desktop's Code tab**

The session title, shown in the title bar of an open session, is also the control for renaming. In the Code tab of Claude Desktop, where each conversation with Claude Code is a session with its own chat history, you open the session and click its title to give it a new name.